Reply text can be streamed piece by piece from Claude Managed Agents with event deltas (beta), but the words of a thinking block cannot be obtained that way. For thinking, a client gets an `event_start` saying a block has begun and later a buffered event that reports progress with no content inside. For replies, `event_delta` fragments come after the `event_start`. The type with fragments is `agent.message`, and the start-only type is `agent.thinking`.